**Q: Paytm Payment Gateway on the Claude marketplace: how many tools, and what are they called?**

It provides 12 tools, and every name begins with the prefix `fetch_`. In the order the Claude marketplace listing gives them, they are:

```
fetch_all_orders
fetch_payment_options
fetch_card_bin_details
fetch_order_status
fetch_payment_links
fetch_transactions_by_link_id
fetch_refund_status
fetch_refunds
fetch_subscription_status
fetch_order_by_transaction_id
fetch_settlement_orders
fetch_settlements_by_date
```

Going by their names, three concern orders, two concern payment links, two concern refunds and two concern settlements. The remaining three cover payment options, card BIN details and subscription status. Paytm Payment Gateway connects a Paytm merchant account to Claude, and the listing says Claude works directly with that account.